The Enterprise Admin Console's configuration can take over a Claude Desktop device that has a managed profile or registry policy. The move happens when the device's user signs in to an organization that uses the console and chooses that organization. From then on, six keys from the profile or its bootstrap server stop applying: `sshHostAllowlist`, `sshConfigs`, `disableDesktopLocalSessions`, `sshTransport`, `sshClientPath`, and `sshHostSandboxUnavailable`. This holds even for keys that the console leaves unset. An administrator who allows the move should also set the SSH settings that they rely on in the console.